Marcus has sat through coding tutorials that build a to-do list from scratch, and none of them prepared him for his actual job: changing code that other people wrote. He wants practice on something closer to that.

Anthropic's workshop "Claude Code, Level 1: From Ticket to Pull Request" is set up differently. Attendees work in Claude Code on a real codebase, not a to-do app. The project is a fintech merchant console that they have never seen before, and the task is a real ticket against it. Because the code is unfamiliar, Marcus would be doing the kind of work he does every week. If he gets stuck during the free 90-minute session, Claude Code experts are on the call to answer questions and unblock him.